**Troubleshooting: nowhere to post a problem with an MCP SDK**

**Symptom.** You hit a problem with a Model Context Protocol (MCP) SDK. Its GitHub repository offers no Discussions, and you cannot open a discussion in modelcontextprotocol/modelcontextprotocol either.

**Cause.** Both results are expected. Every MCP SDK and project repository has its own issue tracker and its own Discord channel, and most have Discussions turned off in favor of Issues. The main exceptions are modelcontextprotocol/modelcontextprotocol and the registry. In modelcontextprotocol/modelcontextprotocol, only people with write access can open a discussion, and Discussions there carry meeting agendas, meeting notes and announcements.

**Fix.** Sort the problem into one of three kinds.

- *The SDK misbehaves and you can reproduce it.* File an issue on the repository that the bug affects, which here is the SDK's own.
- *You are unsure how to use MCP.* Start from the documentation.
- *You want to suggest a feature or discuss the SDK's development.* Go to the MCP Contributor Discord. Each SDK has a channel named `#<lang>-sdk-dev`, where `<lang>` stands for the language. A project that is not an SDK has a channel in the style of `#inspector-dev`. Working groups use `#<name>-wg`, interest groups use `#<name>-ig`, and `#general` is for project-wide discussion.

**Common wrong turn.** Pasting the bug into a Discord channel and waiting does not report it. The Contributor Discord is not a support channel, so a reproducible bug still needs an issue on the affected repository.